# Questions and answers: the `crossSessionInbound` setting in Claude Code

**Which values does it take?**
There are three: `"accept"`, `"hold"`, and `"refuse"`. Claude Code doesn't recognize anything else.

**What happens if I mistype it in my own settings?**
Suppose a user, project, local, or `--settings` file contains this entry:

```text
"crossSessionInbound": "reject"
```

Claude Code ignores the value and shows this warning:

```text
"crossSessionInbound" must be one of "accept", "hold", "refuse"; received "reject". This value was ignored. While it is present, cross-session messages can be held for your approval. Set it to one of the values above.
```

**If the value is ignored, can I leave it there?**
Leaving it has an effect. While the bad value remains in the file, cross-session messages can be held for your approval.

**How do I fix it?**
Change the key to `"accept"`, `"hold"`, or `"refuse"`, or delete the key from the file.

**Does the same typo behave differently in managed settings?**
Yes. In managed settings, which an administrator controls, Claude Code falls back to the strictest option and treats the unknown value as `refuse`. The warning then says that cross-session messages are turned away until an administrator fixes it. When the warning names managed settings, ask the administrator to correct the value.

**Why did I never see this warning before?**
Your earlier version may predate it. Before v2.1.248, Claude Code ignored an unrecognized `crossSessionInbound` value and gave no warning.